For an internal experiment, data scientist Tomás wants to measure how urgency wording affects a lead-and-helpers agent team. His first attempt changed the system prompt, the task text and the helper briefs together, so he could not tell which edit mattered.

He can borrow the design of "Multi-agent teams under latency pressure and budgets", a Python notebook in the Claude Cookbook built on the Messages API. Its two system prompts, `LEAD_SYSTEM` and `HELPER_SYSTEM`, say nothing about time. When `latency_pressure=True` is passed to `run_team`, one sentence, `TIME_MATTERS`, is appended to the lead's task and each helper's brief: "Time matters here: do not spend time that can be avoided, and the earlier a correct result is obtained, the better." That sentence is the only difference between stock and pressured prompts, although the pressured arm also shows an elapsed-time clock line. The default model is `claude-fable-5-1`; Claude Opus 5 and earlier are not fully tested.